A regional sales report at a point-of-sale software vendor comes back with test accounts included. The developer checks her Agent Skill, the `SKILL.md` instructions that Claude loads for reporting queries, and the rule to filter those accounts is already there.

Mentioning a rule in a Skill does not guarantee that it gets applied, and this one may not be prominent enough. She shares the current `SKILL.md` with the Claude instance that helps her refine the Skill, describes the miss and asks about prominence. Possible fixes include:

- reorganizing the Skill so the rule stands out
- strengthening the wording, such as "MUST filter" in place of "always filter"
- restructuring the workflow section

After applying the changes, she tests similar report requests with a Claude instance that has the updated Skill loaded.